A Hide/Show toggle accompanies every artifact that the claude-api skill's full hill-climbing report can display within a transcript. What sits under the toggle varies: preformatted text in a `<pre>` for structured data and plain text, the browser's built-in viewer for a PDF, a sandboxed iframe with scrolling for a web page, and inline drawing for pictures and vector graphics. The attachment's `kind` selects among these, with the values `json` and `text`, `pdf`, `html`, and `image` and `svg` respectively.